Passing `agent` in a deployment update is how a Claude Managed Agents (beta) scheduled deployment moves to the newest version of its agent. The value is the same agent ID the deployment already uses, and the C# and Go SDKs spell the field `Agent`. The step is needed because a deployment, which starts sessions on a cron schedule, runs one version of its agent and holds on to that version even when the agent changes.